Google Cloud projects form the access boundary on Claude Models on Google Cloud (Anthropic managed). Resources that certain people or services must not reach belong in a project of their own, because a separate workspace in the same project doesn't limit access. Each project has its own Anthropic organization. For that reason the account setup is repeated in every project, starting from step 2, which is enabling the services.